Risk registers, impact analysis and controls, used to identify, assess and mitigate operational risks, are covered in Anthropic's Operations plugin by the `risk-assessment` skill. Audits, certifications, regulatory deadlines and policy adherence belong to `compliance-tracking`. Capacity, utilization, forecasting and budget belong to `resource-planning`. These three pieces of domain knowledge, which Claude applies automatically when they are relevant, come with the Operations plugin in the GitHub repository anthropics/knowledge-work-plugins.